**Q: What is `allowImplicitToolCalls` in MCP?**

It is a hypothetical parameter from SEP-1577 (Sampling With Tools, created 2025-09-30), floated out of scope and not added by that SEP:

```
CreateMessageRequest.params.allowImplicitToolCalls = "none" | "thisServer" | "allServers"
```

It came up in the idea of a Model Context Protocol client calling other servers' tools by itself during sampling, where a server requests a model completion from the client. The parameter would matter only if the protocol wanted to give the server some control over those calls. The SEP noted that the idea is possibly similar to the intended semantics of `includeContext` set to `thisServer` or `allServers`, the context inclusion parameter that it soft-deprecated. It also flagged high potential for privacy leaks or abuse with cross-server tool calls.